**Code review flagged my agent instructions for containing a token. Overkill?**

*I templated an API key into the system prompt of a Claude Managed Agents agent so it can call our service. Only the agent reads it, so what's the harm?*

The reviewer is right. A key written into the system prompt persists in the session's event history, and the same is true of a key sent in a user message, so moving it there doesn't help.

Take it out of the prompt and store it in a vault, where Anthropic injects it after the request leaves the sandbox. If a vault doesn't fit, as with `environment_variable` credentials on self-hosted sandboxes, which aren't supported yet, register a custom tool so your orchestrator holds the key and makes the call.